`@JsonIgnore` on every `public` member of a class leaves the Claude Java SDK with nothing to put in a structured outputs schema, and the SDK responds with a validation error. The same error occurs for a class with no fields or getter methods at all, and for one whose members are non-`public` and all lack `@JsonProperty`. Each class must produce at least one schema property.

```java
static class Draft {
    @JsonIgnore
    public String text; // the only member is excluded: validation error
}
```